**How to fix an app that still calls Claude Sonnet 4.5 on the Claude API**

These steps are for a developer whose app names Claude Sonnet 4.5 in its Claude API requests. Anthropic announced that model's retirement in a Claude changelog entry dated Nov 30, 2026, and requests to it now come back as errors.

**Step 1: Find the retired model IDs.** The model ID is the identifier in a request that selects a model. Search the app for both of these strings, because each of them now produces an error on the Claude API:

```
claude-sonnet-4-5-20250929
claude-sonnet-4-5
```

An app that uses either one stops working and stays that way until the ID is changed.

**Step 2: Change the model.** Anthropic recommends Claude Sonnet 5.5 as the model to move to. Wherever one of the old IDs appears in a request, replace it with this one:

```
claude-sonnet-5-5
```

**Step 3: Follow the migration guide.** Swapping the ID is only one part of the move. The changelog entry says to change the model "and follow the migration guide for the other changes to make," so the work continues in that guide after the new ID is in place.

As an example, an app with one request naming `claude-sonnet-4-5` and another naming `claude-sonnet-4-5-20250929` gets an error from both. Both requests need `claude-sonnet-5-5`, along with the changes from the migration guide.